**What skill-development teaches about skill structure**

The skill-development skill in Anthropic's plugin-dev toolkit teaches that a skill for a Claude Code plugin is a `SKILL.md` file with YAML frontmatter. A skill follows progressive disclosure, presenting content in the order metadata → SKILL.md → resources. It has a strong trigger description containing specific phrases. Its writing style is imperative/infinitive form and third person. Bundled resources are organized in `references/`, `examples/` and `scripts/`.